Sales season means many short product questions for an outdoor-gear shop's chatbot. The developer wants the workspace allowed 2,000 requests a minute, wants its custom input-token cap gone, and would like one Python call for both.

The Anthropic Python SDK's `client.organization.workspaces.rate_limits.update` method, part of the Rate Limits API, does this. The client reads an Admin API key from `ANTHROPIC_API_KEY`.

```python
import anthropic

client = anthropic.Anthropic()

entry = client.organization.workspaces.rate_limits.update(
    "rlt_01NwFawrTvAijwqn8AjKVBPS",
    workspace_id="wrkspc_01JwQvzr7rXLA5AGx3HKfFUJ",
    limits=[
        {"type": "requests_per_minute", "value": 2000},
        {"type": "input_tokens_per_minute", "value": None},
    ],
)

for limit in entry.limits:
    print(f"{limit.type}: {limit.value}")
```

The first argument is the rate limit group's ID, which differs by organization. The integer sets an override, and `None` clears one so the organization's value is inherited again. The method returns the group's entry, and each item in `entry.limits` exposes `type` and `value`. Enforcement follows within about an hour; Claude Platform on AWS doesn't support setting these limits.